**Q: We're rolling out Claude for Government across several agencies, and a few people say they can't get in. Is there one place that tells me what's wrong, or do I have to click through every setting?**

There is one place: the Readiness page in the tenant admin portal. It lists whatever is stopping your tenant's organizations from using Claude, and for each item it tells you where that item gets resolved. The page is built for tenant administrators in two situations. One is setting up a deployment. The other is yours, where users in some organization are unable to use Claude and you need the reason. Its checks cover domains, routing rules, sign-in failures and billing, among other things.